**Billing for the Claude API**

Billing for the Claude API is set up in the Claude Console. An organization interested in building with the API creates a Claude Console account, and billing setup is one of the tasks it handles there, together with creating API keys and adding users to its team. Anthropic's Commercial Terms of Service apply to the organization's access to the API.